Three models account for the whole gap between platforms when a Claude Managed Agents agent has to stay responsive during tool calls. Claude Mythos 5, Claude Mythos 5.1, and Claude Mythos 5.2 appear among the 14 models offered identically on Claude Models on Google Cloud (Anthropic managed) and the Claude API. They are absent from the 11 offered on Claude Platform on AWS. These counts describe async tools, a beta feature of Claude Managed Agents.